Hikers using a trail-planning chat mention a sore knee, a late start and a closed bridge while the app is condensing the earlier talk. Once the summary lands, those details vanish, because the developer reused code that overwrites the entire message list.

Overwriting everything is right for the Claude API's regular compaction loop, which waits for the summary and replaces the whole history. Background compaction (beta `compact-2026-09-04`, select models) lets the conversation continue during the request, so it replaces only the messages that the request held.

Suppose the request carried messages 1 to 5 and messages 6 to 8 arrived while it ran:

| Moment | History |
| --- | --- |
| Request sent | 1, 2, 3, 4, 5 |
| While it runs | 1, 2, 3, 4, 5, 6, 7, 8 |
| After the swap | compaction block, 6, 7, 8 |

The compaction block holds the summary, and the hiker's newest remarks follow it intact.